Easel, the mod built into Claude Code that draws charts in the terminal, is available in Claude Code 2.1.330, along with the charts it produces. Anthropic's changelog entry of November 20, 2026 lists Pro and Max plans, plus eligible Team and Enterprise plans. The operating systems it names for easel are macOS and Linux.